A Connector Request Block in the beta Connectors API for Claude Enterprise organizations stops members from asking for one directory connector in claude.ai, and it does not depend on an earlier request. It can exist for a connector that nobody has asked for. The block is also independent of the `status` field of a Connector Request.